A campaign with a real return of 4.7× can be reported as 194× if its ad spend is set against revenue the ads never touched. That happens in a worked example where Shopify online sales are only 2.4% of a roaster's business, yet the whole-company QuickBooks figure is handed to a growth skill. Sharing one number between chained steps works only when both steps measure the same thing; otherwise the result is catastrophic. The example and that judgment belong to `shared/chain-seams.md`, the chain-seams guide in Anthropic's Small Business plugin.